**Why would anyone describe a development technique as "bad" on purpose? I saw that said about Ralph.**

The help command of the Ralph Loop plugin for Claude Code says the Ralph Wiggum technique, which repeatedly gives Claude the same prompt, is described as "deterministically bad in an undeterministic world". The point of the phrase is that the technique's failures are predictable. Because the ways it goes wrong can be anticipated, the person running the loop can improve results systematically by tuning the prompt.